The HTTP method of a request determines which allowance it spends on the beta Claude Tag API, which is available only to Claude Enterprise organizations. A `POST` or `DELETE` spends from a pool that permits a burst of 60 and refills at 1 per second, the change budget. A `GET` spends from a pool that permits a burst of 120 and refills at 2 per second, the read budget. These rate limits stand apart from the organization's other Admin API limits, and every key in the organization shares them.